A postdoc is planning a series of experiments on plant stress responses and has to survey prior work before writing the research plan. His current method is a spreadsheet of abstracts that he skims and ranks by hand.

Literature review of this kind is a common use of the Scholar Gateway connector by Wiley in Claude. With it, Claude helps identify, summarize and evaluate relevant literature, either as individual articles or in aggregation, and delivers cited insights. He could ask Claude to summarize one study, then ask what a group of papers shows when taken together, and follow the DOI links to verify each claim. He connects it at Settings > Connectors, clicks "Connect", and authenticates with his Wiley account. Scholar Gateway requires a Wiley subscription and, in beta, searches Wiley content only.